**Q: Which mutation creates TRES Finance rollup rules?**

Use `createSubTransactionRollupRules`. Rollup rules consolidate repetitive sub-transactions into one entry per day or month, and the tres-rollup-rules skill in the TRES Finance plugin for Claude Code runs this GraphQL mutation through the `execute` tool of the TRES Finance MCP connector:

```graphql
mutation CreateRollupRules($rules: [RollupRuleCreationRequest]!) {
  createSubTransactionRollupRules(rules: $rules) {
    results {
      rollupRuleId
      validationIssues { blocking type message }
    }
  }
}
```

The `$rules` variable has the type `[RollupRuleCreationRequest]!`, so one call accepts a batch of rules. The response holds a result for each rule, with its `rollupRuleId` and any `validationIssues`, each of which carries `blocking`, `type` and `message`.